**Getting Zoom to notify an app about meeting and webinar streams**

For a webhook endpoint to hear when a Zoom meeting or webinar RTMS stream becomes ready or ends, the app's General App in Zoom Marketplace has to be subscribed. Starting from the app settings, the developer navigates to Features → Access, turns on Event Subscription and clicks Add Event Subscription. There the webhook endpoint URL is entered, a search for "rtms" brings up the events to select, and Done followed by Save finishes the job. This procedure comes from the RTMS webhooks reference of the partner-built Zoom plugin in anthropics/knowledge-work-plugins.